**When to send `prefix_mismatch_behavior: "drop_block"`**

`"drop_block"` tells the Claude API to drop thinking blocks that failed the prefix check, for example because content before them changed, and let the request succeed. Use it after a prefix check 400 error, on that conversation's later requests. Dropping thinking has a cost, so don't send it on all conversations to hide errors. This Python call uses the required beta header, with `history` holding the affected conversation:

```python
response = client.beta.messages.create(
    model="claude-opus-5-6",
    max_tokens=16000,
    thinking={
        "type": "adaptive",
        "block_binding": {"prefix_mismatch_behavior": "drop_block"},
    },
    messages=history,
    betas=["thinking-binding-controls-2026-08-01"],
)
```